**Where a computer toolset double-click lands in the Claude beta Messages API**

Two rapid presses of the left mouse button can land in either of two places under the computer toolset of the Claude beta Messages API. With a `coordinate` supplied, the double-click goes to that (x, y) pixel position, and without one it falls wherever the cursor currently is. The tool is `double_click`, and its input object is `BetaComputerDoubleClickInput`.